Holding a Business Associate Agreement (BAA) with a cloud provider might look like permission to send protected health information (PHI) through any feature on that cloud. One Claude offering on Amazon Bedrock where this does not hold is Enterprise Frontier Safeguards (EFS), now in beta. Traffic containing PHI is off limits for EFS there, even with the cloud provider BAA in place.